"Check input validation" is a well-scoped assignment for a parallel agent, while "read lines 1 to 50" is the kind of split that Anthropic's Python orchestration mode example (Claude API, `claude-opus-5-6`) discourages. Each piece of work should cover a single concern, component or question. The user's request determines how many pieces there are: reviewing a module a few hundred lines long seldom takes more than roughly ten, and auditing a large codebase broadly may warrant a higher number. The model reads this guidance in the section labeled "Granularity" within the description of `Workflow`, the custom tool that runs subtasks as parallel agents.